**I assumed the version header was mandatory on every call. Do I have to send one when deleting an external key config?**

For the Claude API's Delete External Key endpoint (`DELETE /v1/organizations/external_keys/{external_key_id}`), the `anthropic-version` header is optional. It takes a string value. Anthropic's examples for this endpoint do include it, with the value `2026-10-21`, on the Claude API as well as on Claude Platform on AWS and on Google Cloud (Anthropic managed). On the Claude API the call looks like this:

```bash
curl https://api.anthropic.com/v1/organizations/external_keys/$EXTERNAL_KEY_ID \
    -X DELETE \
    -H 'anthropic-version: 2026-10-21' \
    -H "Authorization: Bearer $ANTHROPIC_API_KEY"
```